**Preparing a multi-line key file**

An integrations developer receives a multi-line key file for signing in to a CRM vendor's API. She wants Claude Code's self-hosted Agent Proxy to hold it, and she wonders whether she can copy it over unchanged.

For OAuth 2.0 client credentials or JWT bearer, the proxy expects the unencrypted key's PEM text, base64-encoded with no line breaks:

```bash
# Linux
base64 -w0 <key-file>
# macOS
base64 -i <key-file>
```

The key type also matters. Both credential types take an RSA key of 2048 to 4096 bits in PKCS #1 or PKCS #8 form. Client credentials also accept an EC key on P-256, P-384, or P-521 in SEC 1 or PKCS #8 form. Since her vendor uses JWT bearer, she needs RSA.